**Kept thinking: the three validity conditions**

Kept thinking means the thinking blocks in turns sent after a Claude API compaction block (beta, `compact-2026-09-04`). On models with preserved thinking, such as `claude-fable-5-2`, it stays valid only while all three conditions hold:

1. Every compaction request since the thinking was produced ran on a model with preserved thinking.
2. The kept turns directly follow the summarized messages and are sent unchanged.
3. `system` and `tools` don't change. The exception is a tool marked `defer_loading: true` that nothing has referenced.